**Q: My custom command in Claude Code has a `!` shell line that suddenly gets refused, and the message points at characters I can't even see. What's going on?**

The line most likely contains raw control characters. Claude Code 2.1.290, released October 5, 2026, changed both skills and custom commands to refuse a `!` shell command that contains them. There are two exceptions: tab and newline are still allowed. The refusal comes with a message that shows where the offending characters are, so use it to find those positions in your command or skill, remove the control characters, and run it again.